`get_content`, one of the four read-only tools in the Claude Academy connector, reads a single item from Anthropic's learning site given its Academy path or URL. Lessons, tutorials, and use cases are returned in full. For a course, the tool returns the summary, the objectives, and the ordered lesson list. Quizzes and members-only lessons are the exception: they return a summary, objectives, and outline but no text, and have to be opened on academy.claude.com.